The error format of Anthropic's OpenAI SDK compatibility layer stays consistent with the OpenAI API, so failures from the Claude API arrive in the shape that an official OpenAI SDK user knows. The detailed messages inside those errors are not equivalent to OpenAI's. For that reason the message text has only two proper uses, logging and debugging. Setting `n` to 2, for instance, returns a 400 error whose message can be logged but should not steer program logic.